**`mcpdo connect @sandboxed -- docker run ...`**

`mcpdo connect` can take a container as its stdio command, which contains a stdio MCP server that you don't fully trust. In the example, `@sandboxed` names the connection. Without it, the connection would be named `docker`. Adjust the network and mount flags to what the server needs. `mcpdo` is the experimental connection client in the `@modelcontextprotocol/inspector` package.

```bash
mcpdo connect @sandboxed -- docker run -i --rm --network none -v "$PWD:/work:ro" <server-image>
```